**New to this: Claude Code on Bedrock refused my request instead of moving it to another model. What do I do right now to keep working?**

Change the model yourself and send the request again. Inside the session, run:

```
/model
```

Pick another model, then retry. When a safety classifier flags a request, Claude Code can re-run it on a fallback model, but a flagged request can also end with a refusal. The manual switch is the remedy for that case on Amazon Bedrock, Google Cloud's Agent Platform, and Microsoft Foundry. It's also worth confirming that automatic fallback is set up, since on these three providers the setup begins with setting the `ANTHROPIC_DEFAULT_OPUS_MODEL` environment variable to an Opus model ID.